**Changing Claude Code settings in the middle of a session**

Most changes to a Claude Code settings file take effect in the session that is already running, in addition to the file being read when a session begins. The word "most" matters, since it doesn't cover every edit. This holds for the global `~/.claude/settings.json`, for the project's `.claude/settings.json`, and for your personal project file, `.claude/settings.local.json`.